Before any titling can be read from a custodian such as Schwab, the household's accounts have to be located, because custodians organize data by account and have no notion of a household. The rule in `partials/rules/account-only-systems.md` governs that lookup. Once the accounts are found, the custodian provides their owners and owner roles, any named beneficiaries it reports, and whether each is registered as individual, joint, IRA/Roth or in a specific trust. This sequence belongs to Step 4 of the estate-and-tax-brief skill in Anthropic's Claude for Financial Advisors plugin.